The Infobip Documentation plugin, listed on the Claude marketplace, lets users find, browse and reference Infobip material directly from Claude. It covers four kinds of content: product documentation, API guides, setup instructions and release notes. According to its listing, the plugin is "Useful for answering product, technical, and implementation questions fast."